A streaming service is giving team leads a self-service portal for putting budget codes on claude.ai projects. All requests pass through one backend credential. The developer expects that a lead who enters the ID of someone else's private project will be stopped, the way a person would be.

The credential has wider reach than that. The codes are project tags, set through the Admin API (beta, Claude Enterprise) with an Enterprise Admin API key that the primary owner creates in claude.ai. Such a key goes further than a person: it reads project tags on private projects and sets them there too. `GET` requests need the `read:project_tags` scope and `POST` requests need `write:project_tags`.

A project being private therefore doesn't keep the backend away from its tags. If leads should edit only their own projects, the portal has to make that check before calling the API.